**I set up Claude Desktop's third-party inference myself and it worked fine. Since IT pushed a profile, I can't edit the configuration window and my settings seem to be gone. Is this a bug?**

This is the intended behavior. Once a managed source, such as an MDM profile or registry policy, sets any Claude Desktop key other than the app-behavior keys, three things follow. The managed configuration takes effect, the in-app configuration window turns read-only, and the values authored locally in the `configLibrary/` folder are ignored. The rule isn't triggered by app-behavior keys alone. To change a setting now, ask IT to update the managed configuration.